Suppose the database password is `ab\cd` and it sits in the middle of a `key=value` connection string, with more keys after it. For a self-hosted Claude Managed Agents server to start after an upgrade, from whatever release, wrap the password in single quotes and place a backslash before the backslash, as you would before a quote:

```
password='ab\\cd' host=db.example.com
```

The single-quote requirement is triggered whenever a further key follows either `password` or `sslpassword`.